To find the identifier of an outcome (a goal graded against a rubric) in Claude Managed Agents (beta), watch the session's event stream. The client does not choose this value; the server assigns it. Once `user.define_outcome` has been sent, the event reappears on the stream with server-set additions, namely `processed_at` and the identifier itself, `outcome_id`.